Pointing a Claude message at an earlier upload takes a nested PHP array with two separate `type` keys, which are easy to mix up. The outer one describes the block and is `document`. The inner one, under `source`, is `file`. Beside it sits the ID of the Files API upload, taken from the `$file` object that `$client->files->upload()` returned. The Anthropic PHP SDK (0.43.0 or later, no beta header) spells that key `fileID`, with both letters of ID in capitals:

```php
$block = ['type' => 'document', 'source' => ['type' => 'file', 'fileID' => $file->id]];
```